**What comes with a Claude Security finding? How do I know which to fix first?**

Each finding, meaning a vulnerability that Claude Security reports, carries two things. The first is a severity rating, judged against the project's threat model, which Claude Security generates from the code and the team can review and edit. The second is an explanation of how an attacker could reach the vulnerable code. Anthropic's October 21, 2026 announcement says the aim is to let teams fix what is actually reachable first. Findings can also include a diagram of the attack path.